**Ninety days, not three calendar months**

Three months of retention comes to exactly 90 days for chats and projects in a Claude Enterprise organization, whichever calendar months the period spans. The count works this way because every month is treated as 30 days long. Thirty days is also the shortest time an Owner or Primary Owner can choose. Both rules belong to the custom data retention controls available to Enterprise plan customers.